**Our checklist says to recheck caching whenever we adjust effort. A colleague wants to add "and whenever we change models." Overkill?**

Add it. Claude's prompt cache is scoped per model, so a cache that was healthy on one model tells you nothing certain about the next one you try. That scoping is one reason a cost-reduction search re-runs the caching health check after every model decision as well as every effort decision.

The check is short: cache breakpoints are set, the cached prefix has no dynamic content, and `cache_read_input_tokens` is nonzero in responses. Skip it after a model change and a silent invalidation can distort the cost you record for that model.